**Q: Anthropic's embeddings guide is all about Voyage AI. Can I take that as the decision made and skip comparing vendors?**

No. The guide uses Voyage AI by MongoDB for its model lists and examples, but it also tells developers to assess a variety of embeddings vendors and find the best fit for their specific use case. Anthropic has no embedding model of its own, so an app on Claude Platform needs an outside provider, and Voyage AI is presented as one option.

When you compare candidates, look at how large each model's training dataset is and how relevant it is to your domain, how fast lookups and end-to-end responses are, and whether you can continue training on private data or specialize a model for a narrow domain.